**What fields come back from Zoom's meeting summary call?**

In the example response shown by the Zoom plugin's AI Companion Integration guide (Anthropic's knowledge-work-plugins repository), `GET /v2/meetings/{meetingUUID}/meeting_summary` returns identifying fields `meeting_uuid`, `meeting_id` and `meeting_topic`, plus start and end times for both the meeting and the summary. The AI-generated content sits in a `summary_content` object with a `summary` string, a `next_steps` list and a `keywords` list:

```json
{
  "meeting_uuid": "abc123...",
  "meeting_id": 12345678901,
  "meeting_topic": "Weekly Team Sync",
  "meeting_start_time": "2024-01-15T10:00:00Z",
  "meeting_end_time": "2024-01-15T10:45:00Z",
  "summary_start_time": "2024-01-15T10:00:00Z",
  "summary_end_time": "2024-01-15T10:45:00Z",
  "summary_content": {
    "summary": "The team discussed Q1 roadmap priorities...",
    "next_steps": [
      "John to finalize design specs by Friday",
      "Sarah to schedule customer interviews"
    ],
    "keywords": ["roadmap", "Q1", "design", "customers"]
  }
}
```